**Holding back a helper agent's report**

Jonas, a QA engineer, has Claude Code delegate test triage to subagents. He wants to stop reports that lack reproduction steps, so his script asks for confirmation whenever one is handed back. In auto mode, no prompt ever shows and the reports go through.

The tool that delivers a subagent's report is `SubagentHandback`, and his script is a `PreToolUse` hook returning `"ask"`. In auto mode, that decision normally leads to the permission prompt, but no prompt appears for `SubagentHandback`. The call runs even if the auto mode classifier objects.

To stop the call, the hook has to return `"deny"`:

```json
{
  "hookSpecificOutput": {
    "hookEventName": "PreToolUse",
    "permissionDecision": "deny",
    "permissionDecisionReason": "Add reproduction steps to the report."
  }
}
```

If the hook keeps denying, the subagent ends without delivering a report through this tool.